**Q: Our OAuth redirects carry the code and state. Does Claude's express admin setup need anything extra on the way back?**

Yes, your issuer. Express admin setup is the Enterprise Managed Auth flow (Claude Team and Enterprise plans) in which an administrator registers a trusted issuer for your connector from Claude. For it, every redirect back to Claude must include the `iss` parameter defined in RFC 9207, set to the `issuer` value from your authorization server metadata.

You also declare the behavior in that metadata by setting this field to `true`:

```json
{ "authorization_response_iss_parameter_supported": true }
```